`server_tool_use` blocks, which record calls to tools that the Claude API executes, are matched to their results by ID. The result block's `tool_use_id` equals the call's `id`, and position plays no part in the pairing. When Claude calls a server tool and one of your client tools together, the call appears in the first response and the result in the second. That second response does not repeat the `server_tool_use` block.

Call, in the first response:

```json
{
  "type": "server_tool_use",
  "id": "srvtoolu_01HxbWnMRmbWyMfUtJKC45rA",
  "name": "web_fetch",
  "input": { "url": "https://example.com/article" }
}
```

The `web_fetch_tool_result` in the second response has `"tool_use_id": "srvtoolu_01HxbWnMRmbWyMfUtJKC45rA"`.